**Changing `system` or `tools` on a model with preserved thinking**

On a model with preserved thinking, a thread conversation that moves to a new system prompt or tool list should go without its thinking blocks. The SDK helper for Claude API message threads (beta, server-held conversations) offers two ways to carry a conversation into a new thread, and only one suits this case. Forking brings the thinking blocks along. Starting from the params lets you leave them out, so read `thread.params` (Python; `thread.Params` in C# and Go) and pass the edited version to the method that creates a helper.